More than 200 for `n_genes_by_counts` and less than 20 for `pct_counts_mt`: a CITE-seq cell must meet both thresholds to be kept ahead of totalVI training. Genes are filtered with a `min_cells` of 3.

```python
sc.pp.calculate_qc_metrics(adata, qc_vars=['mt'], inplace=True)
adata = adata[adata.obs['n_genes_by_counts'] > 200].copy()
adata = adata[adata.obs['pct_counts_mt'] < 20].copy()
sc.pp.filter_genes(adata, min_cells=3)
```

The `mt` flag in `adata.var` marks mitochondrial genes, recognized by the human prefix `MT-` or the mouse prefixes `mt-` and `Mt-`. These settings make up the RNA QC step of `citeseq_totalvi.md` in the scvi-tools skill of Anthropic's Bio-Research plugin.